A shadow run is the last step before moving a workload to a new Claude model configuration: the winner of the evaluation runs in shadow on a slice of traffic ahead of cutover, and the evaluation suite keeps running afterward. Anthropic's published cost figures reflect list prices when they were measured and drift as models and prices change. A workload's escalation rate, how cleanly its tasks split, and its transcript length move them as well.